The Atlassian Teamwork Graph CLI plugin, listed in the Claude marketplace for coding agents like Claude Code, does not bundle a binary in the plugin itself. It installs a lightweight CLI (command-line interface), and that CLI handles authentication via OAuth. Users connect and authenticate with their Atlassian account by running `/twg-setup` after installation.